Overriding a header that the Anthropic PHP SDK sends by default is possible for most headers, though not all. With a token obtained through Workload Identity Federation or a CLI sign-in, for example, the SDK supplies `Authorization` on its own. Outside exceptions of that kind, your value takes the place of the existing header on the Claude API request when you pass it as `requestOptions: RequestOptions::with(extraHeaders: ['my-header' => 'value'])`.